**I've had a useful back-and-forth with Claude in a DM thread and want to fork it to my team's channel. Why won't that work?**

The `!fork` command in Claude Tag (Claude in Slack) works only from threads in public channels. Threads in direct messages, group DMs, and private channels can't be forked. The reason is audience: forking would carry the conversation to a different set of people than the ones it took place among.

To use `@Claude !fork <prompt>` or `@Claude !fork #channel <prompt>`, you need to be inside a public-channel thread that Claude is part of. When you name another channel as the destination, that channel must be public as well, with both you and Claude as members.